**`provider_config` shape for a Google key? EFS, Python.**

When a platform registers its Cloud KMS key for Enterprise Frontier Safeguards (EFS, beta) on Claude models on Google Cloud, `provider_config` has two fields: `type` set to `"gcp"`, and `key_name` holding the key's full resource path. A `display_name` goes beside it:

```python
client = anthropic.Anthropic()

external_key = client.organization.external_keys.create(
    display_name="efs-google-cloud-us",
    provider_config={
        "type": "gcp",
        "key_name": "projects/KEY_PROJECT_ID/locations/LOCATION/keyRings/KEY_RING/cryptoKeys/KEY",
    },
)

print(external_key.id)
```

Make this call only after you have given the EFS key service access to the key through its IAM bindings, and sign in with admin access, since a Console Admin API key can't save keys. Keep the printed ID, which starts with `ekey_`; you pass it per region when you save your buckets and keys with the data controls API.